A `CLAUDE_CODE_USE_*` provider variable or a non-default `ANTHROPIC_BASE_URL`, exported in a user's shell, makes Claude Code skip the server-managed settings fetch for that user's sessions. Server-managed settings are the organization-wide configuration that Claude for Teams and Claude for Enterprise Owners deliver from Anthropic's servers. Both `claude doctor` and `/status` report that the fetch was skipped and what caused it.